**Q: Years of habit say to build an `httpx.Timeout` when I want different read, write and connect limits. Same thing for the Claude Python client?**

Same idea, different class. The Anthropic Python SDK accepts an `anthropic.Timeout` in place of a single float when you want separate limits:

```python
import anthropic

client = anthropic.Anthropic(
    timeout=anthropic.Timeout(60.0, read=5.0, write=10.0, connect=2.0),
)
```

Here the read, write and connect timeouts are set to 5.0, 10.0 and 2.0. Your habit is the risk: since version 1.0, the `anthropic` package is built on `httpx2`, and `anthropic.Timeout` is `httpx2.Timeout`. An `httpx.Timeout` created from the `httpx` package is rejected or fails at request time, so use `anthropic.Timeout` for Claude API clients.